Status takes one of four values for each row of the options table, the lever-by-lever record from a measured latency search on a Claude API workload. A lever (a candidate latency change) is kept, dropped, can't tell or not tried. The last value comes with an extra requirement: a "not tried" entry must carry its reason, such as "not available" or "needs an eval". The tags placed on diffs (*measured*, *quality not checked*, *proposed*) follow from this column.